An engineer at an online bookstore is replacing the certificate authority (CA) that setup created for a Claude Enterprise MCP tunnel. Setup ran and the certificate check printed `OK`, yet he wants evidence that the CA really is a new one, since setup keeps a stored CA that it finds.

The evidence is the fingerprint. He prints the CA fingerprint again and compares it with the one he recorded at the start.

If the two match, the CA wasn't replaced. He revokes nothing, checks the procedure's conditions (on Helm, for example, that `setup.skip` isn't `true`), and restarts at the step **Delete the stored CA**.

If they differ, he waits. On Helm, no old pod may remain. On Docker Compose, every added host needs the new server certificate. After that, he tests the tunnel with a tool call.